Students should encounter a worksheet task on its own terms, even when a support they had earlier is gone. A note reading "Try it without the organizer" or "(No annotation frame this time)" draws attention to the removal, so neither belongs on the page. An organizer printed with Task 1 and absent from Task 3 just does not appear there, and nothing comments on it. Claude receives this instruction from rule R6 ("Invisible modifications") in the social studies reference of `k12-lesson-differentiation`, Anthropic's skill for adapting lessons into tiered versions.